**Prediction as the basis of AI responses**

AI models like Claude work by prediction. Every output that such a model produces, whether it is a one-line answer or a long explanation, has a prediction process behind it. When a person asks Claude to suggest a title for an essay and receives a suggestion, that suggestion is the result of prediction, and the same is true of the reply to the next message and the one after it.

The word "prediction" can make the process sound simple. For AI models like Claude, the mechanism is much more complex than most people would think, so the word is an accurate name for what happens but not a full account of how it happens.

One distinction shows where the simple picture goes wrong. Writing and thinking are separate matters:

- **Writing** refers to how the response is produced. An AI model like Claude writes one word at a time.
- **Thinking** refers to what goes on in the model behind that text. The model does not think one word at a time.

A student who learns that the text comes out word by word may conclude that the model's thinking must also advance one word per step. That conclusion is mistaken. The word-by-word description applies to the writing and does not carry over to the thinking.

An accurate summary therefore holds three statements together: the output of an AI such as Claude comes from prediction, the mechanism of that prediction is more complex than it first sounds, and writing a single word at a time does not mean thinking a single word at a time.